# Decision Guide: Do You Need `/product-legal:matter-workspace`?

The `matter-workspace` skill belongs to the Product Counsel (product-legal) plugin in Anthropic's `anthropics/claude-for-legal` repository. It is a thin file-management layer that stops context from one client or engagement from leaking into another. Whether it applies depends on how you practice.

**You are in-house with one client.** You don't need it. Workspaces are off by default, and in-house users work at practice level only. The skill's first instruction to Claude is to read `~/.claude/plugins/config/claude-for-legal/product-legal/CLAUDE.md`, the practice profile, and check its `## Matter workspaces` section. When `Enabled` is `✗`, the skill does not run. Claude is told to explain that workspaces are off and not to raise an error, because the disabled state is the expected one for in-house users.

**You serve several clients but were configured as in-house.** Claude's explanation points you to `/product-legal:cold-start-interview --redo`, where you select a private-practice setting. Editing the `## Matter workspaces` section also turns workspaces on.

**You are in private practice: solo, small firm or large firm.** You are the intended user, and workspaces turn on during the cold-start interview, the plugin's first run. Pick a subcommand by need; a slug is the matter's short name.

- To start an engagement, `new <slug>` creates a workspace after a short intake.
- To see your matters, `list` shows each with its status and active flag.
- To move to another matter, `switch <slug>` makes it active.
- To finish a matter, `close <slug>` archives it.
- To work outside every matter, `none` detaches you to practice level only.